While reviewing code for a recipe-scaling app, a team lead spots a call that starts a Claude run and passes the model name, the instructions and the tool list alongside it. The author wanted one customer's run to behave a little differently.

That shape is a mistake in Claude Managed Agents (beta). `model`, `system` and `tools` are fields of `agents.create()`, which makes the agent, a persisted configuration. They are not top-level fields of `sessions.create()`, which starts a session (one run) that references an existing agent.

To fix it, the author moves those three fields into a one-time `agents.create()` call, stores the returned ID, and has `sessions.create()` point to it with `agent: "agent_abc123"`. For the customer who needs different behavior, Managed Agents has a separate mechanism for overriding agent configuration for a session, and single-session changes go through that mechanism.